**Q: Which tools does the ICD-10-CM Coding Skill call for lookups? Any shell or network access?**

All code lookup in the ICD-10-CM Coding Skill goes through the ICD-10 Codes connector, which is bundled with the Claude for Healthcare plugin in the anthropics/healthcare repository. The connector's tools used by the skill are:

- `search_codes`
- `lookup_code`
- `validate_code`

The skill itself requests no shell access and no network access. It depends on the connector to confirm each diagnosis code against a current ICD-10-CM source, and if the connector is unavailable, the skill stops and asks for it.